When an organization deploys Claude Desktop with its own configured inference provider, nightly summary generation is missing from Chat. Storage is local in this setup: memories sit on the user's device, and Anthropic infrastructure does not hold them. Both points describe the Memory feature as it works in Claude Desktop on third-party (3P).